# Worked example: reviewing a plugin with a hardcoded token

Suppose a Claude Code plugin configures its Model Context Protocol (MCP) server with this block:

```json
{
  "headers": {
    "Authorization": "Bearer sk-hardcoded-token"
  }
}
```

Measured against the plugin-dev toolkit's MCP authentication reference, the block fails at once, because hardcoding tokens is on its list of things never to do. The rest of that list gives a reviewer more to look for: tokens committed to git, tokens shared in documentation, HTTP used instead of HTTPS, tokens stored in plugin files, and logging of tokens or sensitive headers.

The repaired block refers to an environment variable:

```json
{
  "headers": {
    "Authorization": "Bearer ${API_TOKEN}"
  }
}
```

The author gets there in the reference's five migration steps. First the variable goes into the plugin README. Next the configuration switches to the `${VAR}` form, here `${API_TOKEN}`. The author then tests with the variable set, removes the hardcoded value and commits the changes.

Two slips are worth checking during the test. If the token isn't found, `echo $API_TOKEN` shows whether the variable is empty, and `export API_TOKEN="your-token"` fills it. The word `Bearer ` also has to survive the edit, since a bare value such as `"sk-abc123"` is the wrong format and `"Bearer sk-abc123"` is the right one.

The change covers several recommended practices: environment variables for tokens, storage in env vars rather than files, and required variables documented in the README. The reviewer can confirm the others separately: HTTPS or WSS always, token rotation, and OAuth handling authentication when it is available.